**Q: Our scripts clone repos over SSH and query GitHub with GraphQL. Will Claude Code sessions still run them behind the self-hosted Agent Proxy?**

Neither will work. Git over SSH and GitHub's GraphQL API both fail through the self-hosted Agent Proxy, the public beta proxy that sits in your network between self-hosted Claude Code sessions and the services they call. Other git and GitHub access is possible, but it needs setup. An HTTPS git clone, for example, is refused when no Claude Tag bundle or directly added connector or domain allows the host, unless the clone uses Anthropic-managed git. Plan to change the SSH clones and GraphQL queries before you put those sessions behind the proxy.